No network access and no API key are available to the commands that agents issue or to the tests that get executed in the claude-quickstarts pull request review crew. That isolation affects Mac users, who must pick either a Linux virtual machine or a container that permits user namespaces, something Docker's default profile does not allow. The tool that needs those namespaces, and that wraps each command and test, is `bubblewrap`, installed through a package manager.